An inventory spreadsheet at a car-sharing company has a blank column: for each Claude Platform workspace, is Anthropic's team able to review safety findings? Two rows need filling. One is a workspace created this morning for a trip-summary feature, and the other is the support workspace that uses the company's own storage and reviewers.

The setting is called Anthropic Human Review: a small, specialized team at Anthropic can review what automated safety monitoring finds. New workspaces that use Anthropic-managed storage have it on by default, so the trip-summary row reads "on" unless an Organization Admin changed it or a workspace policy enforced another setting.

The support workspace uses Enterprise Frontier Safeguards, the option for bringing your own storage and doing your own review. Workspaces that use it always have Anthropic Human Review off, so that row reads "off."